**Q: Two custom tools in one Claude request. Do I flip strict mode once for both?**

No single switch does that; `strict` belongs to each tool definition. It is a top-level property of that definition, a sibling of `name`, `description` and `input_schema`, so every tool that you want enforced carries its own flag. In Python, one definition looks like this:

```python
{
    "name": "get_weather",
    "description": "Get the current weather in a given location",
    "strict": True,
    "input_schema": {
        "type": "object",
        "properties": {"location": {"type": "string"}},
        "required": ["location"],
        "additionalProperties": False,
    },
}
```

Give your second tool the same `"strict": True` line at the same level. When the stop reason is `tool_use`, each strict tool's `input` then follows its own `input_schema`.